**Q: I like to check things before reports get made. Month-end-prep stops and asks me first, doesn't it?**

Yes. Step 6 of the month-end-prep skill in Anthropic's Small Business plugin is an owner sign-off gate, where Claude is told to show this summary:

```
Needs attention (uncategorized or unreconciled):  X of X resolved
Settlement discrepancies:                        X flagged, X resolved
Suspicious duplicates:                           X flagged, X cleared
Missing receipts:                                X outstanding
Payroll cross-check:                             matched / X difference / no payroll connector
```

Claude then asks: "Ready to write the P&L summary and export the close packet?" The skill tells Claude not to proceed to Steps 7–8, the profit and loss narrative and the close packet export, without your explicit confirmation.